Three minor issues was the lowest count among the Zoom Video SDK Windows samples, and it went to WinForms. The Win32, C++/CLI Wrapper and WPF samples had 4 minor issues apiece. All four earned a Good rating and were judged ready for production, on the condition that fixes are applied. These results come from the Production Quality Review in the Windows UI integration guide of the partner-built Zoom plugin in Anthropic's knowledge-work-plugins repository.